**Users can edit an earlier message in our chat UI, and Claude Sonnet 5.6 then says "bound to a different conversation". Can the thread be saved?**

Yes, with a beta option. When you send a thinking block back, the API checks that nothing before it changed, and by default an edit causes that 400 error. If the edit is unavoidable, send the `thinking-binding-controls-2026-08-01` beta header and set this in the Messages API request:

```json
"thinking": {
  "type": "adaptive",
  "block_binding": { "prefix_mismatch_behavior": "drop_block" }
}
```

The API then drops the failing thinking blocks. Keep the header and the setting until that conversation ends. The field is `prefixMismatchBehavior` in Java and PHP, and `PrefixMismatchBehavior` in C# and Go. Use it only as a stopgap, since dropping blocks can raise output tokens.